An IT administrator is reviewing a vendor's product, which advertises support for several optional add-ons to the Model Context Protocol (MCP). He wants to tell which ones the protocol's own maintainers stand behind.

Those are official MCP extensions, and SEP-2133, created on 2025-01-21, gives him two things to check. Official extensions live inside the MCP GitHub organization at https://github.com/modelcontextprotocol/, and they use the `io.modelcontextprotocol` vendor prefix in their extension identifiers, as in `io.modelcontextprotocol/oauth-client-credentials`. They are officially developed and recommended by MCP maintainers.

An identifier such as `com.example/websocket-transport` carries another vendor's prefix, so it does not follow the official pattern. Location alone is not proof, because experimental extensions are also maintained within the MCP organization without being officially accepted. SEP-2133 is a historical record, and the current MCP specification is authoritative.